An engineering lead, Yusuf, has his company's coding instructions delivered centrally to every developer. Colleagues used to complain that these plain instructions brought up a security dialog asking them to approve. He wants to know whether that still happens, and which settings keep the dialog.

Claude Code 2.1.260 changed server-managed settings on this point. A managed CLAUDE.md, set with the `claudeMd` key, no longer triggers the security approval dialog.

The exemption is narrow. These server-managed settings still require approval:

- hooks
- shell-command settings
- sandbox settings
- unsafe `env` settings

If Yusuf's organization distributes only `claudeMd`, it does not set off the dialog. If the organization adds a hook or an unsafe `env` value, approval is still required for it.